To print Claude's text only when the reply finished naturally, a Python script filters `response.content` by block type and guards the loop with a stop-reason check:

```python
client = anthropic.Anthropic()
response = client.messages.create(
    model="claude-opus-5-6",
    max_tokens=1024,
    messages=[{"role": "user", "content": "Hello!"}],
)
if response.stop_reason == "end_turn":
    for block in response.content:
        if block.type == "text":
            print(block.text)
```

Applications with async tools need more than this, because nothing here waits for an unfinished tool call. The guard's value, `end_turn`, is the stop reason that the Messages API returns most often.